Critique, UX writing, accessibility audits, research synthesis, design system management and dev handoff are the kinds of work that one Claude Cowork plugin is built to accelerate, and that plugin is named Design. Some users have an admin who manages plugins and may not see it yet. Those users can still run a competitive heuristic audit (scoring competitor screens against usability heuristics) in Claude Cowork, because the prompt for that audit does not depend on the Design plugin.